Because a product requirements document (PRD) is often wrong or out of date, a legal review built on it cannot stand in for talking to the product manager. Claude's review can bring the open questions to the surface, but a person has to put them to the PM. That limit is one that the `launch-review` skill sets for itself in the product-legal plugin of Anthropic's claude-for-legal GitHub repository.